**Does paying more for Claude Fable 5.2 buy a bigger context window than Opus, Sonnet or Haiku?**

It doesn't. Claude Fable 5.2, Claude Opus 5.6, Claude Sonnet 5.6, and Claude Haiku 5.5 all offer a 1M-token context window and a 128K-token max output on the synchronous Messages API. Their base prices per million tokens (MTok) do differ, with Claude Fable 5.2 at the top:

| Model | Input / MTok | Output / MTok |
| :---- | :---- | :---- |
| Claude Fable 5.2 | $8 | $40 |
| Claude Opus 5.6 | $4 | $20 |
| Claude Sonnet 5.6 | $2 | $10 |
| Claude Haiku 5.5 | From $0.10 | From $0.50 |

Claude Fable 5.2 costs twice as much as Opus 5.6 and four times as much as Sonnet 5.6. The reason to choose it is demanding reasoning or long-horizon agentic work.